Headroom, in eval hill-climbing, is where a Claude-powered app still has room to improve on the eval. One example approach to the loop dedicates its early rounds to finding it. Instead of staying on one part of the app from the start, those rounds try different levers. The three that the example names are tool descriptions, the system prompt and the `effort` setting.